**Q: I heard the Cowork built-in browser is off for Enterprise, so we can ignore it and it will stay off. Correct?**

Only for a limited time. On Enterprise plans, the built-in browser in Claude Cowork (a browser inside the Claude Desktop app that Claude uses for web tasks) is off by default at launch. Starting September 10, 2026, it switches to on by default unless your organization has turned it off. So leaving the setting alone won't keep it disabled after that date; an Owner or Primary Owner needs to turn it off. Team plans differ: there the built-in browser is on by default as it rolls out.